A small accounting firm's internal assistant has been uploading client spreadsheets and reports to Claude for months. The developer now wants an admin screen where staff can see what is stored, inspect one item, remove old ones and fetch content. The Claude Files API, which stores uploaded files for use in Messages API requests, has a method for each job on `client.files` in the Anthropic TypeScript SDK:

- `list()` enumerates the files.
- `retrieveMetadata(fileId)` reads one file's metadata.
- `delete(fileId)` removes a file.
- `download(fileId)` fetches a file's content.

The table view maps to `list()`, the detail panel to `retrieveMetadata`, and the two buttons to `delete` and `download`. These calls need SDK 0.119.0 or later and no beta header. The Files API is not available on Amazon Bedrock or Google Vertex AI.